**Q: I saw something called process-letter in Anthropic's financial-services repo. What does it do?**

A: The process-letter skill is part of the Investment Banking plugin in Anthropic's GitHub repository anthropics/financial-services. It drafts process letters and bid instructions for sell-side M&A processes. Its scope has three parts: instructions for the initial indication of interest (IOI), which is a buyer's first-round submission; procedures for final bids; and logistics for management meetings. The plugin's README lists it among the Deal Materials skills, next to cim-builder, teaser, buyer-list and datapack-builder. The skill is defined in `plugins/vertical-plugins/investment-banking/skills/process-letter/SKILL.md`.